**Q: I'm matching on tool names in Anthropic's small-business plugin. Are they the same whether a connector comes from the plugin or from the owner's account?**

The prefixes differ. A connector can be registered under the plugin or attached to the owner's own account, and each registration has its own naming form:

```text
plugin-scoped: mcp__plugin_small-business_<server>__<tool>
owner's own:   mcp__<Server>__<tool>
```

The plugin's connector-neutrality file, `shared/connector-neutrality.md`, requires that "Anything that matches on tool names must match both forms." It treats the two registrations as one connector and has skills call whichever entry is authorized, so the tool in use may carry either prefix.